**A pairing conversation about approval prompts in Claude Managed Agents**

Ines was building an approval queue for a Claude Managed Agents app with the TypeScript SDK, and she showed her plan to Tomas.

**Ines:** My plan is to wait for `session.status_idle`, and then show whatever needs approval.

**Tomas:** That follows the usual case. When a tool call evaluates to `ask`, the session goes idle until it receives a `user.tool_confirmation`, the event that allows or denies the call. Async tools break the assumption, though. With those, only the one call waits, and the idle might not come at all. React to the tool-use event itself.

**Ines:** So I watch `agent.tool_use` for `evaluated_permission === 'ask'`.

**Tomas:** That one, plus `agent.mcp_tool_use` and `agent.custom_tool_use`. All three types can carry `ask`, and the handler should check each of them.

**Ines:** Suppose three calls are pending and the reviewer approves them all. Can one confirmation cover the group?

**Tomas:** No. Respond once per tool-use event that has `ask`, so three pending events mean three confirmations through `client.beta.sessions.events.send()`.

**Ines:** And I identify each call by a `toolu_...` ID?

**Tomas:** That's the common mistake. `tool_use_id` wants the ID of the tool-use event, `event.id`, which typically starts with `sevt_`:

```ts
await client.beta.sessions.events.send(session.id, {
  events: [{ type: 'user.tool_confirmation', tool_use_id: event.id, result: 'allow' }],
})
```

**Ines:** After `'allow'`, is my part finished?

**Tomas:** For an `agent.custom_tool_use` event it isn't. Allowing a custom tool's call grants permission, and running the tool remains your client's job.